AI Visibility - Automations.app is a plugin listed in the Claude marketplace on claude.com. Its listing describes it as 14 evidence-based skills that deal with how things show up in answers from AI assistants. The areas named are sampled AI answer visibility, prompt panels, brand mentions, citations, recommendations, competitive gaps, factual accuracy, variation and reporting, all across AI assistants. Among the included skills are ai-visibility-baseline, ai-visibility-citation-map and ai-visibility-executive-report.